**Q: I'm new to Anthropic's Terraform provider. My agent gets some of its tools from an MCP server. Where do those show up when I read the agent, and what can I see about them?**

They appear in the `tools` list of the `anthropic_beta_agent` data source, which retrieves a Claude Managed Agents agent by its required `agent_id`. An MCP toolset entry sits under `tools.mcp_toolset` and has three read-only attributes. The first, `mcp_server_name`, is a String. The second, `default_config`, is a nested attributes object holding the resolved default configuration for all tools from an MCP server. The third, `configs`, is an attributes list whose items each carry a `name`, an `enabled` flag and a `permission_policy`.